**Users keep getting "should I follow these instructions?" from our assistant**

*Our support bot runs on the Claude API. After a knowledge-base search, Claude sometimes stops and checks with the end user before following directions that came back with the search. Users are baffled. Where do I look first?*

Look at what your code puts in the `tool_result` block, which carries the search output back to Claude. The likely cause is that your own instructions are riding inside that content. Claude is trained to regard instructions in tool results as potentially untrusted third-party text, and asking the user to confirm is one symptom of that. Return just the search data, and deliver your directions outside it: in a `user` turn following the `tool_result`, or in a mid-conversation system message on models that support one.